**Results of `StartLiveTranscription()`**

`StartLiveTranscription()` on `IClosedCaptionController` (here `g_captionController`) returns an `SDKError` in the Windows Zoom Meeting SDK. The Zoom plugin's captions guide (anthropics/knowledge-work-plugins) reads `SDKERR_SUCCESS` as transcription started, `SDKERR_NO_PERMISSION` as host rights needed or the feature disabled, `SDKERR_WRONG_USAGE` as the feature being unavailable in this meeting, and `SDKERR_SERVICE_FAILED` as the service failing to start.

```cpp
SDKError err = g_captionController->StartLiveTranscription();
switch (err) {
    case SDKERR_SUCCESS:
        std::cout << "Transcription started" << std::endl;
        break;
    case SDKERR_NO_PERMISSION:
        std::cerr << "No permission (need host or feature disabled)" << std::endl;
        break;
    case SDKERR_WRONG_USAGE:
        std::cerr << "Feature not available in this meeting" << std::endl;
        break;
    case SDKERR_SERVICE_FAILED:
        std::cerr << "Service failed to start" << std::endl;
        break;
    default:
        std::cerr << "Error: " << err << std::endl;
}
```